Claude Fable 5.2 as orchestrator, taking Claude Opus 5.5's place over Claude Sonnet 5.5 subagents, cost 19% more and scored about the same on Anthropic's internal defect-search benchmark. Working alone from `low` to `high` effort, Fable 5.2 scored 3.2 to 7.5 points higher than it did with Sonnet 5.5 subagents, for 2.2 to 3.4 times the cost. It also led Opus 5.5 alone at `high` by 1.6 to 5.9 points, for 1.5 to 2.4 times the cost.